A false positive rate near zero was the result when teams required their verifying agent to build a proof of concept that confirmed each exploit. The step before that, introducing an adversarial verifier that tries to disprove findings, had by itself cut the rate of non-exploitable discovery findings roughly in half. The combination significantly lightened later triage and patching work. These results are Anthropic's, drawn from the security teams it worked with and published on May 27, 2026 in "Using LLMs to secure source code."